**Q: If I connect Claude to our firm's research systems with my own login, it can see everything the firm has stored there, correct?**

That is mistaken. Anthropic's guide "The AI investment firm" explains that connectors each person signs in to use that person's existing permissions. A connector is the link Claude uses to pull data from another system. Through a connector of this kind, Claude reaches only the documents the signed-in person has access to. The condition matters: the statement applies to connectors that each person signs in to individually. The guide makes the point while describing how teams research their archives with Claude Enterprise.